**Q: Computer use can drive any app a person can. Why not skip all the other tools and use it for everything?**

Speed is the reason. Computer use is the most general tool option on Claude Platform, and it is also the slowest, because a fresh screenshot is typically needed after each batch of mouse and keyboard actions. Prefer narrower tools whenever they cover your use case. Editing files and running tests is a job for the text editor and bash tools, reading long web pages fits web search with web fetch, and a task that stays inside a web browser fits the browser use tool. Reach for computer use when nothing else fits, such as legacy software without an API or a workflow spanning several desktop apps.